**Which target models get fallback code from `/claude-api migrate`?**

*List, please. Moving to Claude Sonnet 5.5.*

Claude Sonnet 5.5 is included. The `claude-api` skill's `migrate` subcommand performs fallback setup, which means adding code that retries refused requests, for these target models:

- Claude Sonnet 5.6 and Claude Sonnet 5.5
- Claude Opus 5.6, Claude Opus 5.5 and Claude Opus 5
- Claude Fable 5.2, Claude Fable 5.1 and Claude Fable 5

The retry code uses server-side fallback, the SDK middleware or a fallback credit. With server-side fallback, the setting is typically:

```text
fallbacks: "default"
```